**`ANTHROPIC_PROFILE` and its place in the Ruby credential order**

`ANTHROPIC_PROFILE` is third in the order that the Anthropic Ruby SDK release for Claude API version `2026-10-21` follows. Ahead of it are `ANTHROPIC_API_KEY` and `ANTHROPIC_AUTH_TOKEN`; behind it are the workload identity federation variables and then the active profile on disk. The search happens only if `Anthropic::Client.new` received no credential argument. Either of the first two variables counts as unset when empty, whereas earlier versions let an empty `ANTHROPIC_API_KEY` hide the token and everything after it. Platform clients keep their own rules.